**Claude Code stops waiting for a response at 5 minutes**

On Bedrock, Vertex, Foundry, gateways and custom base URLs, Claude Code gives up on a first response after 5 minutes. The limit used to fall at 5 to 6 minutes, until the release of December 14, 2026, Claude Code 2.1.347, set it at 5. If your setup needs more time than that, increase the value of `CLAUDE_STREAM_IDLE_TIMEOUT_MS`.